Anthropic's Corporate Counsel Plugin has several features that reference Slack, Google Drive, SharePoint, Box, Intralinks or Datasite. The prerequisites in its README say these integrations require MCP servers, the connectors to those services, configured in `.mcp.json` at the repo or user level, and that they are "not bundled with the plugin." Skills and agents detect what is available at runtime. Without the servers, the plugin falls back to file output: drafts are written locally and tracker files are written to disk.